**Q: New here. What is Command by Asana, and how big is a team in it?**

Command by Asana is a product for managing large engineering teams. As of Anthropic's September 29, 2026 article on Asana, Asana's own engineering organization runs on Command and uses it to manage its automated coding loop, in which customer feedback is gathered, synthesized and handed to coding agents that turn it into pull requests. The grouping inside Command is the team space, which holds a group of 10 to 12 engineers who work on one product.